The status panel of a home-inspection app shows "waiting for kickoff" until the backend sends the agent a message saying "begin." Its developer notices that the agent is already drafting the report before that message goes out.

That behavior is expected for outcomes in Claude Managed Agents (beta). An outcome describes the finished result and includes a rubric, a markdown list of criteria used to grade the work. The `user.define_outcome` event is itself the start signal: the agent gets going on receipt, and no additional user message event is required. The kickoff step can be removed.

```python
client.beta.sessions.events.send(
    session_id=session.id,
    events=[
        {
            "type": "user.define_outcome",
            "description": "Write the inspection report as a single document",
            "rubric": {"type": "text", "content": RUBRIC},
        }
    ],
)
```

In this Python call, `RUBRIC` holds the markdown criteria. A `user.message` event can still be sent later to steer the work, but it is optional.